**Keeping new turns in the cache as a thread grows**

An agent that marks only its first request for caching will not have each later turn cached, although unmarked requests might get a partial cache read of the conversation. To have every new turn written, the mark has to appear in each request. In Claude API message threads (beta header `message-threads-2026-08-12`, where the server holds earlier turns), the mark in question is a `cache_control` breakpoint, and placing it on the final block of `messages` triggers the cache write for that request.